Why does Claude Tag have a certain setting in one Slack channel? Answering that takes seeing both the settings in effect there and the origin of each. From October 23, 2026, a Claude Enterprise organization could get this programmatically, then change channel or workspace settings and attach Access bundles the same way. The means was the Claude Tag API, in beta and unavailable to Claude Console organizations.